**Claude Managed Agents and `speed: "fast"` on Claude Fable 5.2**

Claude Managed Agents configurations should lose the `speed: "fast"` setting when an agent moves to Claude Fable 5.2. The setting, which requests fast mode, appears in the agent's `model` object. This differs from the Messages API on the Claude API, where Claude Fable 5.2 supports fast mode. The removal applies to the managed agent, so delete the setting as part of changing the agent's model to `claude-fable-5-2`.